**Q: I filed my first ever bug against one of the Model Context Protocol SDKs, and a maintainer tagged it `needs repro`. Did I do something wrong? Is that a polite rejection?**

What the tag tells you is that information is missing. In MCP SDK repositories, `needs repro` is the status label for an issue that has insufficient information to reproduce it. The maintainers can't make the problem happen from what the report currently contains.

The useful response is to add whatever would let someone else trigger the same failure. For comparison, the status label for an issue that has enough information to start on is `ready for work`. Each issue gets one status label out of five fixed names, and those names are identical across every MCP SDK repository.